**The auto mode classifier and subagent spawns in Claude Code**

The auto mode classifier, the component that evaluates actions when Claude Code runs in auto mode, was extended in version 2.1.178 (June 15, 2026) to cover subagent spawns. From that release, each spawn was evaluated before the subagent launched. The change closed a gap in which a subagent could request a blocked action without review.